SEP-1627 (Conformance Testing) proposed a golden-trace approach to testing Model Context Protocol (MCP) implementations. SEP-2484, the Process proposal created on 2026-03-27 that superseded it, did not carry that approach forward. Its replacement is a scenario-and-checks model, in which a conformance scenario contains checks that exercise a proposal's normative requirements. The change was a trade: language-neutral fixtures were given up in exchange for runtime expressiveness. SEP-1627 also contained ideas for a protocol debugger, which SEP-2484 did not adopt but described as valuable future work.